**Checking a whole response at once with the Anthropic Java SDK**

*I already have the `create()` call. What's the shortest way to confirm that the whole Claude API response is well-typed?*

Chain `validate()` onto the response. It checks upfront that the response is completely well-typed, and you can assign the result to a `Message`:

```java
import com.anthropic.models.messages.Message;

Message message = client.messages().create(params).validate();
```

In this snippet `client` is an `AnthropicClient` and `params` is a `MessageCreateParams`. The explicit call matters because the Anthropic Java SDK's default is lenient. Without validation, a response that doesn't match the expected type causes no exception on receipt, and `AnthropicInvalidDataException` is thrown only when you directly access the mismatched property.